An empty `attempts` list is a possible outcome of Anthropic's fallback credit recovery pattern (Claude API beta, `fallback-credit-2026-07-01`), which queues retries of a refused request on another model. It happens when the refusal has no `fallback_credit_token` and its content includes a `server_tool_use` or `mcp_tool_use` block. The missing token rules out the two token-bearing retries, and the tool blocks rule out the tokenless one. No retry is sent, and the refused response remains the result.